Working in Claude Code on her laptop, Ingrid asked Claude to fetch a sample data file from a connected app. Claude Code reported success, yet the file is nowhere in her repository.

File transfers with connectors (beta) put such files elsewhere. When Claude Code on your computer saves a file from a connected app, it goes into a `connector-downloads` folder under `~/.claude/projects`, and Claude Code shows the path. To use the file in her project, Ingrid asks Claude to copy it there, for example "Copy that file into my project's fixtures folder."

She shouldn't treat the download folder as permanent. By default, Claude Code deletes saved files after 30 days, so anything she wants to keep needs copying. Mode matters as well: nothing is saved in plan mode, so she has to make the request outside it.